**Worked example: a testing team evaluates Claude in Microsoft Foundry**

Consider a hypothetical software team that already works in Azure and wants to use Claude for automated release testing. It has three things to settle.

**Step 1: Find a comparable user.** Momentic does similar work. Its customers describe their tests in plain English, and Momentic runs through the interface to verify that everything works before a release ships. In a statement published when Claude became generally available in Foundry, Momentic said it found Claude Opus especially suited to this task, without naming a version. It also said that, running the model on Azure Foundry, it serves millions of tokens per minute "with the reliability our customers depend on."

**Step 2: Pick a hosting option.** The team wants to keep Azure authentication, billing and governance. Anthropic recommends "hosted on Azure" when running in the customer's Azure environment matters, and that option also includes a US data zone. If the team's design required the full set of API features, or a model not yet available on Azure, Anthropic's recommendation would switch to "hosted on Anthropic".

**Step 3: Work out how the usage is paid for.** Claude in Microsoft Foundry is billed on a single consolidated invoice. Suppose the team's company has a Microsoft Enterprise Agreement. It should confirm that it is an eligible customer, because for eligible customers with such an agreement, Claude usage draws down a Microsoft Azure commitment.